**Getting a descriptive pull request title from Claude Code's /ship**

Claude writes the pull request title and commit message for `/ship` from what was said in the session. Two habits avoid a generic result: invoke `/ship` in the same Claude Code session that produced the change, or make the commit yourself first, on a non-default branch. When the conversation gives Claude nothing to work from, as in a session that didn't cover the change, you fix the title and description afterward on the code host. The generic text that `/ship` falls back to looks like `Update greet.py and 1 more`.